`requiredByOrganization` was added to the output of `claude plugin list --json` in Claude Code 2.1.335 (December 3, 2026). It appears for plugins that your organization requires.

```
claude plugin list --json
```

A related change in that version concerned the managed settings approval dialog, which stopped showing when all an organization does is enable a plugin.